The `anthropic_beta_claude_tag_slack_workspace` resource in the Anthropic Terraform provider has two required arguments. The first, `id`, is a String holding the workspace's identifier, which starts with `slws_`. The second, `settings`, has the type Attributes and holds the Slack workspace's own settings. Terraform clears any setting that is left out of `settings`, and that setting is then inherited.

```terraform
resource "anthropic_beta_claude_tag_slack_workspace" "example_beta_claude_tag_slack_workspace" {
  id = "slws_01Hq8TzW5mKc2YbX7vNd4RfJ"
  settings = {
    enabled      = true
    instructions = "Keep replies short."
  }
}
```